`@anthropic-ai/bedrock-sdk` is the TypeScript package that exports `AnthropicBedrockMantle`, the client for Claude in Amazon Bedrock on the `bedrock-mantle` endpoint. The constructor takes the AWS region as `awsRegion`, and `client.messages.create` sends a Messages API request. Note that `awsRegion` is camelCase while the request field `max_tokens` has an underscore.

```typescript
import { AnthropicBedrockMantle } from "@anthropic-ai/bedrock-sdk";

const client = new AnthropicBedrockMantle({ awsRegion: "us-east-1" });

const message = await client.messages.create({
  model: "anthropic.claude-opus-5-5",
  max_tokens: 1024,
  messages: [{ role: "user", content: "Hello, Claude" }]
});
```